**Am I right that evals and production should share the same runtime? And do we have to build one ourselves?**

You're right about sharing it. Anthropic's article "Don't let infrastructure slow down your agent build" says the agent runtime is where both your evaluation agent and your production agent should run. A runtime lets you pin the harness, package it in a container, and set a network policy with resource limits. In most enterprises, that policy sends the runtime's outbound traffic through the company's egress proxy, which has to allow each host the agent calls. Building it yourself isn't required: the article names Claude Managed Agents as one option for teams that don't want to.